Elena designs websites on a Mac at home and a Windows PC at her studio. On each she first got Claude Code from a package manager, then ran the native installer as well. Both machines now hold two copies, which can cause version mismatches or unexpected behavior, and she wants to keep just the recommended native install.

On macOS, Homebrew removes its own copy:

```bash
brew uninstall --cask claude-code
```

Had she installed the `claude-code@latest` cask, she would substitute that name in the command. On Windows, WinGet removes the copy it installed:

```powershell
winget uninstall Anthropic.ClaudeCode
```

What remains is the native Claude Code install, at `~/.local/bin/claude` on the Mac and `%USERPROFILE%\.local\bin\claude.exe` on the PC. Elena can recheck with `which -a claude` on macOS and `where.exe claude` in PowerShell.